Dana sells handmade candles online and wants two answers each week: are sales up or down, and has any order missed the date she promised the buyer?

With Shopify connected, the business-pulse skill in Anthropic's Small Business plugin answers both in its Commerce section. Claude reads orders, revenue and the sales trend with `list-orders` and `run-analytics-query`, comparing this 7 days with the prior 7. For fulfillment issues it runs `list-orders` filtered to orders that are unfulfilled past their promise, and those orders go on the watch list by name. If Dana also sells through Square and has it connected, its fulfillment issues come from the Square orders API via `make_api_request` and receive the same watch-list treatment as late Shopify orders.